**`SettingRetrieveResponse`**

`SettingRetrieveResponse` is the object that the Claude Compliance API returns from `GET /v1/compliance/organizations/{organization_id}/settings`. It holds the resolved settings in force for one organization at read time. No setting is listed more than once, and the settings keep a fixed relative order. The values reflect the enforced state. One thing the object leaves out is role-based restriction: limits that come from a member's role are not reflected in it.